Anthropic's `k12-check-for-understanding` skill has a path for when the Learning Commons Knowledge Graph is not connected. Claude is told to work from the standard as it knows it and to add a footer to the teacher guide: "The standard, progression, and common errors here reflect general best practice." Nothing is to be said about what was or wasn't retrieved. The skill also forbids inventing Knowledge Graph citations and citing research that Claude hasn't seen.